Claude Mythos models in Microsoft Foundry are meant to be accessed with Microsoft Entra ID tokens. Entra ID tokens are one of two authentication methods that Claude in Microsoft Foundry supports; the other is API keys. The endpoint format is shared by both, `https://{resource}.services.ai.azure.com/anthropic/v1/*`, where `{resource}` is the name of your Foundry resource.